**I run a two-van moving company. I assumed Business Websites by Sitelas was really for online stores and tech startups. Is that right?**

No, the Business Websites by Sitelas plugin for Claude is aimed at local businesses, and movers are one of the types its Claude marketplace listing names outright. The full list runs through plumbers, electricians, HVAC, roofers, handymen, painters, landscapers, movers, auto shops, spas, gyms and clinics, and it ends with "other local businesses", so the named trades are examples of the intended audience and the list is open-ended. Online stores and startups are not among the businesses it names. For a moving company, the listing's pitch is that you build and run your business website from Claude.